Larger organizations rolling out Claude Code under security and compliance requirements may need role-based permissions, domain capture, or the compliance API. Those three features are the additions that come with Claude for Enterprise, on top of the Claude for Teams feature set. An organization that needs any of them should look at the Enterprise plan.